`sandbox_egress_restricted` is an error code that Update Service Account Workspace Member can return with HTTP status 403. That endpoint, in the Claude API's beta organization API, changes a service account's role in a workspace. The code is found in the response body as the value of `error.details.error_code`. Like any other Claude API method, the endpoint can also return the general HTTP errors.